**How do I get a key for Voyage AI embedding models? I looked in my Anthropic setup and can't find an embeddings model at all.**

Anthropic does not offer its own embedding model, so the key comes from a separate provider. For Voyage AI by MongoDB, the credential is a model API key that you create in MongoDB Atlas:

1. Sign up for an Atlas account, or log in to an existing one.
2. Open your Atlas project and choose **AI Model APIs** from the navigation bar.
3. Click **Create model API key**, give the key a name, and click **Create**.

It is convenient to store the key in an environment variable afterward:

```bash
export VOYAGE_API_KEY="<your model API key>"
```

With that variable set, the `voyageai` Python client (version 0.3.7 or later for Atlas keys) picks up the key automatically.